The tool search tool lets Claude begin a request without a tool catalog's definitions in its context. Tools marked `defer_loading: True` stay out until Claude searches the catalog; the matching definitions then load, and Claude calls the right tool. The Building blocks README in `anthropics/cwc-workshops` lists tool search as generally available for catalogs up to 10,000 tools. Its demo uses sixty admin tools, all deferred:

```bash
python 03_tool_search.py
```